**`-days 1825` in the CA command for a Claude Enterprise MCP tunnel means I can forget about it for the full five years, correct?**

Not for the full five. The number is right: with the **Your own CA** option, where you create the certificate authority (CA) and give it to the tunnel stack's setup component, the CA lasts 5 years, or 1825 days. Your deadline comes earlier than the expiry date, though. You replace your own CA more than 90 days before it expires.

In practice, take the expiry date of `ca.crt`, count back 90 days, and have the replacement done before that day. For a CA created with `-days 1825`, that point is 1735 days after creation.